The keep-or-remove prompt in Claude Code appears when you exit an interactive session and its worktree has work in it. The worktree is the separate working directory and branch that Claude created with git for the session. Choosing to keep it preserves the directory and the branch, so you can return to them later. Choosing to remove it deletes the worktree directory and its branch, and all the work in them is deleted too.